**A missing organization-wide setting**

An organization-owned Plugin that still inherits its marketplace's default has no organization-wide installation setting of its own, so none appears when its settings are listed. Settings that RBAC Groups hold individually are listed regardless. This is how the Claude API endpoint `GET /v1/organizations/plugins/{plugin_id}/installation_settings`, named List Plugin Installation Settings, builds its result: the Plugin's own organization-wide setting when one exists, plus every RBAC Group's own setting. The endpoint is in the Plugins API, which only Claude Enterprise organizations can use.